Companies whose customers use Claude through the company's own product should stop and contact their account team, without linking a second time, in one particular Azure situation. The setup in Azure needs no changes there, because access has been confirmed. The situation is a verified but unlinked Azure subscription: Claude Platform's Verification Portal passed the verification step and then didn't create the link.